"Use one user profile for your whole application" is a path for offering Enterprise Frontier Safeguards (EFS) to customers (beta) without an eligibility check. A user profile is an API record that lets Anthropic tell one customer's or application's requests apart from others. On Claude Platform, the path fits when end users can't send open-ended prompts for open-ended output and your company holds the key and safety data bucket. On a cloud platform, which includes Claude Platform on AWS, ask your account team before taking it.